Some Anthropic Admin API endpoints are reachable only over raw HTTP: the legacy usage and cost reports are still supported but are absent from the SDKs. A curl script that fetches them, or any other `/v1/organizations/*` path, has to state an API version every time, not just on its first call. The header for this is `anthropic-version`, shown here with the example value `2026-10-21` and an Admin API key on the members endpoint:

```bash
curl https://api.anthropic.com/v1/organizations/users \
  -H "x-api-key: $ANTHROPIC_API_KEY" \
  -H "anthropic-version: 2026-10-21"
```